**Upgrades are internal to our team, so I never loop in the people who run the OAuth side. Does that change now that our self-hosted Claude Managed Agents server uses grants?**

It does. Before you upgrade, check the new release's `CHANGELOG.md` for changes to workload authorization grants, and tell each authorization server's administrator about them.

Grants, which are in beta, involve both sides. Your server signs a short-lived JWT that identifies the agent and trades it at the authorization server that protects an MCP server, receiving an OAuth access token in return. If your agents reach MCP servers behind several authorization servers, every one of those administrators needs to hear about the changes.